Claude Opus 4.5 is particularly sensitive to the word "think" and its variants when thinking is off. This matters for chain-of-thought prompts, which ask the model to work through a problem before answering and so tend to contain that word. For this model, try a different verb in the prompt, such as "consider," "evaluate," or "reason through."